A Python developer writing a recipe-design chatbot calls Claude for a history summary, and the program blocks until it returns. She wants to launch that call and go straight to the next question.

Background compaction (Claude Platform beta, select models) does this with the language's own concurrency tool. She records the message count for the later swap, then submits the compaction request on a copy of the history:

```python
from concurrent.futures import ThreadPoolExecutor

executor = ThreadPoolExecutor(max_workers=1)

sent = len(history)
pending = executor.submit(
    client.beta.messages.create,
    model="claude-opus-5-6",
    max_tokens=16000,
    system=SYSTEM,
    betas=["compact-2026-09-04"],
    messages=history.copy(),
    compaction={"type": "summarize"},
)
```

Here `client` is `anthropic.Anthropic()`, `SYSTEM` is the chatbot's system prompt, and `compaction={"type": "summarize"}` asks for the summary. The program doesn't wait on `pending`; it proceeds to the next turn and appends to `history`, while the request works from its own copy.